**Q: I assumed an AI-written earnings preview would stay neutral and just recap the data. Is that how the S&P Global plugin handles it?**

That assumption is wrong for this plugin. The earnings-preview-single skill, in the S&P Global plugin of Anthropic's financial-services repository, tells Claude to take a view, on the grounds that the report is "an earnings preview, not a summary." Claude is to state what it expects, what matters and why, being opinionated while backing the opinion with data. The skill also asks for specific numbers in place of vague wording. Its example is to write "$52.4B revenue, up 5.2% y/y" and not "strong revenue growth," pairing the figure with its year-over-year change.